**Flashcards: model and platform lists for Claude's thinking blocks**

Two terms appear on these cards. *Preserved thinking* determines which thinking blocks (reasoning from earlier turns, sent back by your code) a Claude model can use. The *good-standing rule* lets the API drop a block that another account produced if that account is no longer in good standing, without failing the request.

**Front:** Name the Claude Opus versions whose requests come under the good-standing rule.
**Back:** Claude Opus 5.6, Claude Opus 5.5, and Claude Opus 5.

**Front:** Outside the Opus family, which requests does the good-standing rule reach?
**Back:** Those to Claude Fable models, Claude Mythos models, Claude Sonnet 5.6, Claude Sonnet 5.5, and Claude Haiku 5.5.

**Front:** Where does the Messages API list preserved thinking for all nine supported models?
**Back:** In five places: the Claude API, both forms of Claude Models on Google Cloud (Anthropic managed and Google managed), Amazon Bedrock (bedrock-runtime), and Microsoft Foundry (hosted on Anthropic).

**Front:** You compare Amazon Bedrock with Amazon Bedrock (bedrock-runtime). Which preserved thinking models appear only under bedrock-runtime?
**Back:** Claude Fable 5.2, Claude Mythos 5.2, Claude Mythos 5.1, Claude Opus 5.6, and Claude Sonnet 5.6.

**Front:** Take Claude Sonnet 5.6. Is it under the good-standing rule, and does each Bedrock route list preserved thinking for it?
**Back:** The rule covers it. Amazon Bedrock (bedrock-runtime) lists it for the Messages API, and Amazon Bedrock doesn't.